An engineer at a small online retailer has been asked to get several AI agents running in the cloud. He wants to know whether there is a set of building blocks designed for that job. Claude Managed Agents fits this description: it is a suite of composable APIs for building and deploying cloud-hosted agents at scale. "Composable" means the APIs are pieces a developer combines, and "cloud-hosted" means the agents' sessions run in the cloud. He should note the product's maturity as described by its product manager, Jess Yan: when she wrote "Product development in the agentic era" on claude.com, Claude Managed Agents was in beta.